A membership coordinator at a regional museum sends a monthly newsletter through HubSpot. Renewals from the mailing have dropped, and he cannot tell whether messages are failing to arrive, readers have stopped clicking, people are opting out, or clicks simply no longer turn into renewals.

Those four possibilities line up with what hubspot-email-performance examines. This skill, part of the HubSpot Skills - Automations.app plugin in the Claude marketplace, diagnoses HubSpot marketing email delivery, clicks, unsubscribes, and downstream conversion. Downstream conversion means the results that follow after the email itself, which for the museum would be renewals. Because the skill's scope runs from delivery through to conversion, it covers each point he is unsure about.

He can find the plugin at https://claude.com/marketplace/plugins/hubspot-skills-automations-app and choose "Add to Claude"; hubspot-email-performance is one of the skills it includes.